A **Sign-up in progress** banner in the AWS Console means AWS is arranging your AWS Marketplace subscription; remain there for a few minutes until the automatic redirect. The banner appears after you click **Sign up**, agree to the AWS Customer Agreement, the AWS Privacy Notice, and Anthropic's End User License Agreement, and click **Continue**. Organizations with an Anthropic private offer are prompted to accept it in AWS Marketplace, since the Console finds it for them. This flow is how you register for Claude Platform on AWS from its service page.